After a hackathon, a board-game rules assistant became a paid product for publishers, and it still runs in the place where employees try out ideas with Claude. A second feature, automatic component-list extraction, is about to ship. The company wants to offer Enterprise Frontier Safeguards (EFS) to the publishers, its end customers.

EFS has one organization rule, whether an offering is classified as promptable or non-promptable. Serve all end customers from an external organization, and keep it separate from the organization used internally. The assistant and the extraction feature can share that external organization even if their classifications differ, so the developer moves both there and leaves staff work where it is. Two platforms use a different boundary: on Claude Models on Google Cloud (Google managed), serve end customers from a separate project, and on Amazon Bedrock, from a separate account.